While configuring a self-hosted Claude Managed Agents server for a mobile game's player-support agents, a developer wants their stored logins kept in Google Cloud. She has two identifiers for her Google Cloud project, an ID and a number, and needs to know which one the server expects.

It expects the ID. The `secret_store` section of the settings file makes the server write each new vault credential's secret (a credential kept in a Managed Agents vault) to an outside secret manager. For Google Cloud Secret Manager it looks like this:

```yaml
secret_store:
  type: gcp_secret_manager
  project: my-project        # the project ID, not its number
  prefix: cma-server-prod--
```

The `type` is `gcp_secret_manager`, `project` takes the project ID, and `prefix` is the name prefix that she reserves for the server, such as `cma-server-prod--`. The server's database stores only a reference to each secret written this way.